No person has to touch a tunnel token or certificate in a programmatic-access Helm install of MCP tunnels, which Claude Platform offers in research preview. The cluster's projected ServiceAccount token is exchanged through a federation rule, the tunnel token is fetched, a CA and server certificate are generated, and the CA is registered with Anthropic. Everything ends up in a Kubernetes Secret. The chart's setup component carries out those steps, and a CronJob that runs every day renews the server certificate when needed.